**Q: I'm new to a county human services office and someone mentioned an AI assistant for residents. In Anthropic's version, what does it answer and what does it pass to staff?**

On its Claude for government page, Anthropic presents a use case called "Serve residents faster." A plain-language assistant handles residents' questions on food assistance, health coverage, and housing support, and it does so around the clock. Two kinds of matters go to a person: the assistant hands eligibility decisions and incomplete cases to a caseworker. So in Anthropic's description the assistant does not decide who qualifies for a benefit. The aim Anthropic states is to clear the backlog and answer residents the same day.